**Claude Opus 4.7 and Claude Opus 4.8 compared: what carried over and what moved**

A team upgrading a model needs two lists: the behavior that stays put and the behavior that changes. For Claude Opus 4.8 (`claude-opus-4-8`), released on May 28, 2026 as Anthropic's most capable model at that date, the lists looked like this at launch.

| Area | Claude Opus 4.8 at launch | Relative to Claude Opus 4.7 |
|---|---|---|
| Tools and platform features | Same set | Unchanged |
| Non-default `temperature`, `top_p` or `top_k` | 400 error | Unchanged |
| High-resolution image input | Up to 2,576 pixels on the long edge | Unchanged |
| Minimum cacheable prompt length | 1,024 tokens | Lower |
| Adaptive thinking | Reasoned only when a turn needed it | Fewer wasted thinking tokens at the same effort level |

The unchanged rows meant that a request already free of custom sampling values for Claude Opus 4.7 needed no sampling cleanup. Task budgets, the advisor tool and computer use all added Claude Opus 4.8 support on launch day.

The changed rows affected token use. The minimum cacheable length is the size a prompt must reach before prompt caching applies, so the lower threshold made shorter prompts eligible. The thinking improvement held when adaptive thinking was enabled.

Three more launch values belong in a migration plan. Maximum output was 128k tokens. The context window was 1M tokens by default on the Claude API, Amazon Bedrock, Google Cloud and Microsoft Foundry. The effort parameter defaulted to `high` on every surface, the Messages API and Claude Code among them, so a Claude Opus 4.8 request that left effort unset ran at `high`.